To get Claude answering `@Claude` mentions in a Slack channel that is stuck on the Legacy version of Claude in Slack, an admin switches that channel to the New version of Claude Tag. Guest channels and Slack Connect channels have one more condition, because there the guest setting then determines whether Claude replies. The control sits on the **Advanced** tab of the channel's page under **Claude's access > Channels** (`claude.ai/admin-settings/claude-tag?access=channels`), and it is named **Claude Tag version**.